A gaming forum uses Claude to flag spam posts. The test set holds 95 ordinary posts and 5 spam posts, and the script reports 95% correct. Then the developer notices that a version flagging nothing at all would earn the same number.

When an eval's inputs for a Claude app include both positives (cases that should be flagged) and negatives (cases that shouldn't), accuracy alone is not enough. The eval should report confusion-matrix metrics:

- Precision: of the posts flagged, the share that really were spam.
- Recall: of the real spam posts, the share that were flagged.
- Specificity: of the ordinary posts, the share correctly left alone.

The flag-nothing version scores zero on recall, which exposes what its accuracy figure hid. A label from a fixed set like spam or not spam suits a programmatic check, which is deterministic and free.